Consider a startup with two products: a Spanish-language writing assistant that sends message requests, and an agent that works through tasks given in Japanese. It wants both on one platform with a free choice of model. The Claude API fits, since it lists multilingual support (Claude's ability to work across languages) as Available for all models in the Messages API, which suits the assistant, and also in Managed Agents, which suits the agent.